Scripts in a Claude Cowork skill are small pieces of code that Claude can run for the parts of a process that should happen the same way every time. A skill is a reusable folder of files and resources that teaches Claude a specific kind of work, and scripts are one of four file types it can hold. Examples include a variance calculation, a structured comparison, a chart formatter and a doc reformatter.